A junior associate at a small commercial firm had to draft the part of a motion brief arguing that a contract term had been breached. Her instinct was to open with the story of what the supplier did, since that was the material she knew best. She ran `/brief-section-drafter`, a skill in the litigation-legal plugin of Anthropic's claude-for-legal repository, and asked for the argument on that issue.

The skill instructs Claude to open an argument section with the legal rule rather than the facts. It qualifies this as the usual order, because house style may differ. House style is the firm's format, tone and citation conventions, which Claude loads from `~/.claude/plugins/config/claude-for-legal/litigation-legal/CLAUDE.md` together with the case theory before drafting. Her firm's recorded style decides whether the default order applies to her section.